A freelance translator in Kraków is rendering an article about Anthropic into Polish and meets the figure "45 million" with no explanation. She first reads it as the number of Europeans who use Claude and nearly translates it that way.

The figure is a threshold. It is set out in Article 33(1) of the DSA, and Anthropic compares its average monthly active recipients in the EU against it. "Monthly active recipients" is the measure that Anthropic publishes information on for its online services in the European Union, averaged over a six-month period. For the six months ending 31 October 2025, Anthropic concluded that its average fell well below 45 million. The translator should therefore present 45 million as the Article 33(1) threshold and not as Anthropic's audience size. Anthropic's wording appears on the Claude Help Center page "Designated Point of Contact for Users in the EU".